Rows that repeat a project's ID and also repeat its tag value can look like duplicates in a report from Claude Platform's Usage and Cost Analytics API (beta header `analytics-usage-cost-2026-08-24`). They are normal output, and the request explains them. It may group by an additional dimension, in which case every combination is listed separately. It may instead split the range into periods and give each one a separate row, which happens when the request sets `time_bucket_width`.